A military or veteran family looking for child care, food, jobs and training, kids' programs, or help with schools and special education needs to know where to begin and how to get in touch with a program. Those topics, among others, are covered by a Claude connector that points users to a starting place and shows how to reach each program. It is called Military and Veteran Family Assistant.